A small theater drafts its program notes with a Python script that calls Claude. When a call fails, the stage manager sees a long traceback and cannot tell the developer which request went wrong or what the API said.

The exception from the Anthropic Python SDK already carries both pieces. `e.api_message` holds the `error.message` text of the Claude API's error response, and `e.request_id` holds the `request_id`. Each branch can print whichever one is useful. Below, the branch for the monthly spend cap shows the message, and the branch for any other 429 shows the request ID. The latest SDK version is required.

```python
client = anthropic.Anthropic()

try:
    client.messages.create(
        model="claude-opus-5-6",
        max_tokens=1024,
        messages=[{"role": "user", "content": "Write a note about our spring comedy"}],
    )
except anthropic.EnforcedSpendLimitReachedError as e:
    print("The API says:", e.api_message)
except anthropic.RateLimitError as e:
    print("Send this ID to the developer:", e.request_id)
```